A freelance developer named Lucas has written several Python scripts for a property management firm. Each one opens its own connection to a tool-providing server, and each ends with copied shutdown code to close things properly. He has already forgotten those lines in one script.

The connection he is using is the client session from the MCP Python SDK. It handles the low-level communication with an MCP server, the program that offers tools, but it requires careful resource cleanup when the program shuts down. The Claude Academy course "Claude with Amazon Bedrock" deals with this by wrapping the session in a custom MCP Client class, kept in `mcp_client.py`, that manages the cleanup automatically. Lucas can follow the same pattern: one wrapper class owns the session and its cleanup, and his scripts use that class instead of handling the session directly.